**Our onboarding script invites new members to our Claude Console organization using an API key. A colleague says that's now restricted. True?**

Your colleague is right about the default. Since January 7, 2027, sensitive actions are blocked for API keys by default in a Claude Console organization. Inviting members is one example of such an action, so it is exactly what your script is attempting.

If the script was written before that date on the assumption that an API key could send invitations, the assumption no longer matches the default behavior. The restriction covers sensitive actions as a category and is broader than invitations alone, so review any other automation that uses an API key to act on your Claude Console organization.